**Q: What exactly arrives when I pick "Import as my own," and what will I have to set up again?**

**Import as my own** is the choice Claude Desktop (on Claude for Government, version 6.6395.0 or later) offers when you import a zip file that you exported yourself from another computer. It brings your conversations with their files, plus Claude's memory. Skills you saved, plugins you uploaded, and scheduled tasks come along only if your organization allows them, and they arrive turned off, so you turn on the ones you want. Some data stays behind, such as sign-ins, connectors, and folders you added to a project or task. Claude also doesn't follow imported project instructions until you accept them.